**Q: We're a multi-cloud shop. Am I right that Claude Opus 5.5 can be reached through AWS, Google and Microsoft as well as directly from Anthropic?**

Yes. Anthropic lists five places where Claude Opus 5.5 is offered: the Claude API, Amazon Bedrock, Claude Platform on AWS, Google Cloud, and Microsoft Foundry. Note that Amazon Bedrock and Claude Platform on AWS appear as two separate entries, so AWS has two routes to the model. One platform-specific condition is worth knowing before you plan a rollout: computer use with Opus 5.5 on the Claude API and Google Cloud needs the `computer_toolset_20260801` toolset.